**Q: If I tell the oncall-kit Claude agent I think it has the wrong cause, won't it just dig in and defend what it first said?**

The kit's standing rules forbid that. In Anthropic's oncall-kit, the Claude on-call agent is required to treat your pushback as a hypothesis: check it against the data, come back with evidence either way, and never defend the first answer. You challenge it in the thread as you would a colleague. ONBOARD.md gives this example:

> "could this be the schema change from noon instead?"

"Either way" means the evidence it returns may support your idea or count against it. ONBOARD.md says the arrangement is by design, because you have context that the agent doesn't.